**Our gateway sends keep-alive pings, so a stalled Claude Code stream should stay open indefinitely, shouldn't it? Mine died after roughly twelve minutes.**

Pings buy time, but only a limited amount. Claude Code's event-level watchdog aborts a stream when no response events parse, after 300 seconds by default. Where the byte-level watchdog (the timer watching raw bytes) runs on a connection other than Amazon Bedrock, arriving bytes, pings included, reset the event-level watchdog too. They do so only for a bounded period without a parsed event: about five minutes when bytes arrive at least every 10 seconds.

A Claude apps gateway pings every 15 seconds, and there the period is about 7.5 minutes. A pings-only stream thus ends after about 12.5 minutes at the default timeout, which fits your case if that's your gateway.